Nobody sits above Tobias. He practices copyright and trademark law alone, so a form asking which superior approves his demand letters has no sensible answer.

The cold-start-interview skill, which sets up the ip-legal plugin in Anthropic's claude-for-legal repository, accounts for this. For a solo or small firm without a hierarchy, it tells Claude to skip or reframe the internal approval chain. Instead of asking "who signs off on a C&D" (a cease-and-desist letter), Claude is to ask "when do you call in outside counsel or a colleague for a second opinion." Approvals map to "consult," not "route for approval." The approval table written into Tobias's practice profile should therefore show consult triggers, meaning the situations in which he seeks another lawyer's view, and not internal approval levels. He gets this branch by choosing "Solo / small firm (no hierarchy)" when asked for his practice setting.